**How the `/diff` pane reaches version control**

Showing a session's uncommitted changes means reading from version control, and Claude Code's `/diff` pane has three calls for that. It runs git as a process, read-only, through `$.process.run`, and git is the only program it starts that way. The other two are `$.vcs.detect` and `$.vcs.diff`. All three belong to the `diff` mod, the built-in plugin behind the pane, whose hooks receive `$` as the first argument of `($, e, next)`.